**Worked example: refreshing a store listing with the AppScreens plugin**

The Claude marketplace listing for the AppScreens plugin says that it includes screenshot inspiration, screenshot audits, A/B test planning and release preparation. This hypothetical case follows a developer of a recipe app who uses the audit and release preparation skills, together with a skill for matching a design reference. The order is the developer's own choice.

**Step 1: find the weak screenshot.** The developer's app is on Google Play, and she wants feedback on its screenshots before the next version. She turns to screenshot-audit, the skill that reviews an app's App Store or Google Play screenshots. It tells her which screenshot to fix first, why, and how. Had she been unsure about only one screenshot or a caption, the same skill would apply.

**Step 2: make a reference editable.** She has a reference image showing the look she wants for the replacement. The screenshot-reference-match skill takes a supplied screenshot or listing artwork reference and rebuilds it as native editable AppScreens layers. It is intended for close matches, from origins such as Create with Agent or copied Inspiration references.

**Step 3: prepare the release.** With her build in hand, she uses app-release-prep, which prepares an App Store or Google Play release around the build. The skill writes a release brief and listing copy, and it plans the screenshot changes. Previewing and applying the listing text is a further step that the skill can take with AppScreens connected.